Progress tiles in a genealogy research app show one card per working helper. Now and then an extra card flickers in for something that the developer never listed as a helper, and she wants to filter it out reliably.

The extra entry is an advisor thread. In Claude Managed Agents (beta), each time the primary thread consults its advisor, a model that gives mid-turn guidance, the platform spawns a thread that terminates itself when done. It shows up in the session's thread list with two identifying marks. Its `agent` field has the advisor type and the model that was configured, for example:

```json
{"type": "advisor", "model": "claude-opus-5-6"}
```

Its `parent_thread_id` is set to the primary thread. Checking whether the `type` inside `agent` is `"advisor"` separates these entries from the subagents, so the app can hide them or give them their own style.